`computer_toolset_20260801` is a computer use toolset that Claude Opus 4.8 supports on Claude Platform. Computer use is the capability in which Claude operates a computer, working from images of the screen. The model also supports computer use through the `computer_20251124` tool version. A developer building a computer use application on Claude Opus 4.8 therefore has these two identifiers available: one toolset and one tool version.